An automatic top-up routine in a translation-glossary builder raises the spending cap whenever a job pauses for cost. One night the raise is refused, and the job stays paused.

In Claude Managed Agents (beta), a `stop_reason` of `budget_reached` has a second possible cause. If a budgeted session's usage comes to include a model with no list price, the budget can no longer measure spend. The session can then pause with that stop reason, and any attempt to change the budget is rejected.

Removing the budget resumes the session. With the Python SDK:

```python
client.beta.sessions.update(session.id, budget=None)
```

The routine should treat this step with care, because removal is one-way: a session whose budget was removed cannot be given a new one, and trying returns a 400 error.